**Q: Odd one. I edited my custom system prompt, resumed the session in the Claude Agent SDK for Python, and nothing changed. Isn't the prompt picked up fresh on every request?**

Not by default. Claude Code builds the system prompt on a session's first request, records it, and reuses that recorded version on every later request, including after you resume the session. A changed custom prompt therefore has no effect on an existing session. The same applies to changed `append` text on the `claude_code` preset.

Your edit takes effect once the session is compacted or you start a new session. Alternatively, set `snapshot` to `False` in the `system_prompt` dict to rebuild the prompt on every request, which requires Claude Code CLI 2.1.257 or later.

The CLI version matters here: before 2.1.265, a session with an `append` or custom prompt recorded it only when `snapshot` was True.